**Using prompt eval scores across iterations**

A prompt eval workflow, which grades Claude's responses to a set of test inputs, yields an objective score for every version of a prompt. Those scores can be compared from one iteration to the next. As Claude Academy's Claude with Amazon Bedrock course explains, the comparison leaves you two options: use the version with the best performance, or continue iterating in search of an even better approach.